One catch-up run per task is what users see after a bootstrap server outage on devices with no complete inference provider connection of their own. If Claude Desktop, version 3.6556.1 or later, starts while the organization's configuration endpoint can't be reached, nothing scheduled executes until the server's configuration arrives. Every task that missed its time then executes a single time. This is how scheduled tasks behave on devices that depend on the bootstrap server for their connection.